The Delegation exercise in Claude Academy's AI Fluency Framework Foundations course gives three questions to explore with Claude while building a delegation plan, a division of a task between you and AI. The first asks what the overall vision for the task is and what a good result looks like. The second asks what different pieces of work are needed to get there. The third asks which of those pieces require human expertise, creativity or judgment.